# How to check trace delivery for an Anthropic telemetry destination

A telemetry destination is a registered endpoint to which the API delivers spans, the units that make up exported traces. The `anthropic_beta_telemetry_destinations` data source in the Anthropic Terraform provider (public beta) reports the latest delivery results for each one under `delivery_health.traces`.

1. **See whether anything has been delivered.** `last_success_at` is the time of the most recent successful delivery. It is null if no delivery has succeeded yet.

2. **See whether anything has failed.** `last_error` describes the most recent failed delivery and `last_error_at` gives its time. Both are null until the first failure, and they always change together.

3. **Compare the two times.** A successful delivery does not clear the error fields, so a message in `last_error` may describe a failure that later deliveries have moved past. When `last_success_at` is later than `last_error_at`, a delivery has succeeded since that failure.

4. **Read the message.** Examples include `temporary DNS failure`, `TLS failure`, `timeout`, `connection failure`, `invalid address`, `HTTP error (status 503)` and `redirect (status 301)`. The text `invalid address` has two possible meanings: the hostname doesn't exist, or the address isn't publicly routable. Both are worth checking when it appears.

5. **Look up the likely cause.** The OpenTelemetry export guide explains the likely cause of each error. The message itself carries limited detail, because it never includes the endpoint's response body, a header value, a network address or TLS details. With `HTTP error (status 503)`, for instance, the status code is shown and the body that the endpoint returned is not.